For a flash-card study app's back-to-school surge, a developer plans a script that asks for more capacity automatically. He looks for an endpoint among the Claude Platform on AWS routes, finds none, and separately discovers that the permissions he scoped to the app's workspace do nothing.

Both results follow from how the two rate limit increase actions work. `ListAccountRateLimitIncreaseRequests` and `CreateAccountRateLimitIncreaseRequest` have no public API route. They control the **Request higher limits** button on the Claude Console **Rate limits** page, which also needs the Admin role. They are account-scoped too, so a statement whose `Resource` is a workspace ARN does not grant them. The working statement is:

```json
{
  "Effect": "Allow",
  "Action": [
    "aws-external-anthropic:ListAccountRateLimitIncreaseRequests",
    "aws-external-anthropic:CreateAccountRateLimitIncreaseRequest"
  ],
  "Resource": "*"
}
```

The first action authorizes seeing the button, and the second authorizes sending the request.